Correct tool use by Claude is something to verify and not something to take for granted. Before relying on a Claude API integration with a `send_email` tool, a developer can try a clear request to send a message, a request that leaves out the recipient, and a question unrelated to email, then look at what Claude did each time. Covering various scenarios in this way is the recommended practice of testing tool interactions.